**The usage endpoint as a record of Priority Tier traffic**

`GET /v1/organizations/analytics/usage` counts tokens and requests in Claude Platform's beta Usage and Cost Analytics API, and it includes requests served under a Priority Tier commitment. Such requests are labeled `service_tier: "priority"`, which becomes visible when `service_tier` is listed in `group_by[]`. The companion endpoint, `GET /v1/organizations/analytics/cost`, treats them differently: their token cost there is zero, since the commitment already covers it. The commitment's own fee is billed separately and is absent from that cost data.